**Why editing `ANTHROPIC_BASE_URL` changes nothing on a cloud provider**

A changed base URL, auth token, or Claude API key has no effect on a self-hosted Claude Managed Agents server that calls Amazon Bedrock, Google Cloud, or Microsoft Foundry. With `inference.provider` at anything other than `anthropic`, the server runs without a Claude API key and disregards `ANTHROPIC_BASE_URL`, `ANTHROPIC_AUTH_TOKEN`, and `ANTHROPIC_API_KEY`. That covers the `gateway` value too, unless you've directed the server to take the model gateway's key from one of the three. Under `gateway`, the credential is whatever key or token your gateway accepts.